**My `/context` screen in Claude Code has a new line at the top about exceeding a token limit. What is it telling me?**

That line means your conversation has grown larger than the model's context window, the amount of content the model can take in one request. Claude Code's `/context` command, which breaks down what is using the window, puts the warning above the rest of its output:

```text
Context exceeds the 200k-token limit by 94k tokens — run /compact or /clear to continue.
```

In this example the limit is 200k tokens and the conversation is 94k over it. Versions before v2.1.216 had no such line: `/context` just reported usage above 100% and did not explain what that meant or how to recover.